**Q: I found cma-api.md inside Anthropic's launch-your-agent repo. How current are those API calls, and what happens if one of them fails?**

A: In the GitHub repository anthropics/launch-your-agent, `cma-api.md` is the skill's reference of command shapes for Claude Managed Agents (CMA). Its content comes from platform.claude.com/docs/en/managed-agents/*, read on 2026-06-14 and refreshed against the live docs on 2026-09-21. The file warns that shapes added in that refresh were taken from the docs and had not been run yet. For failures it sets a clear rule: if a call fails on a field name, the "live docs win". Claude is told to check the live docs, adapt the call, and retry once.